Researchers and their institutions can be protected from being compelled to hand identifying information about study participants to a federal, state or local authority. The FDA clinical protocol template in the clinical-trial-protocol skill, hosted in the anthropics/healthcare GitHub repository, names the instrument for this protection as a Certificate of Confidentiality, abbreviated CoC, and says that some studies may need one.